**Instructions that load only for one kind of job**

Directions for a specific, recurring type of work do not need to be in front of Claude during unrelated conversations. Claude supports keeping such directions as a separate set of standing instructions that stays mostly out of the context window until it is wanted. The user triggers the set when it helps, and Claude then loads what it says. This job-specific, triggerable set of instructions is a skill, and it is more flexible than global instructions, which are present in all chats.